**`OAuthError` with `OAuthErrorCode.InvalidToken` in an MCP token verifier**

`OAuthError` with the code `OAuthErrorCode.InvalidToken` is what a verifier throws so that `requireBearerAuth` in the Model Context Protocol (MCP) TypeScript SDK answers 401. Any other exception produces 500. The authorization example uses this split: three `jose` error codes mean the signing keys could not be fetched, not that the token is bad, so those errors are rethrown unchanged.

```typescript
const JWKS_OUTAGE = ["ERR_JWKS_TIMEOUT", "ERR_JWKS_INVALID", "ERR_JOSE_GENERIC"];

// inside the catch block of verifyAccessToken
if (error instanceof errors.JOSEError && !JWKS_OUTAGE.includes(error.code)) {
  throw new OAuthError(OAuthErrorCode.InvalidToken, "Invalid access token");
}
console.error("Could not verify the token:", error);
throw error;
```